Ten days into a 30-day month, the operations lead of a language school sees 6,000 minutes of video use and wonders where the month will end up. The partner-built Zoom plugin in anthropics/knowledge-work-plugins includes `projectMonthlyUsage(currentUsage, dayOfMonth, daysInMonth)` in its minutes-calculation guide. The projection is linear: usage so far is divided by the day of the month, then multiplied by the days in the month.

```javascript
function projectMonthlyUsage(currentUsage, dayOfMonth, daysInMonth) {
  const dailyAverage = currentUsage / dayOfMonth;
  const projectedTotal = dailyAverage * daysInMonth;
  return {
    currentUsage,
    dailyAverage: Math.round(dailyAverage),
    projectedMonthlyUsage: Math.round(projectedTotal),
    projectedCost: estimateMonthlyCost(projectedTotal)
  };
}
```

For the school, `projectMonthlyUsage(6000, 10, 30)` gives a daily average of 600 and a projected 18,000 minutes. That total goes to `estimateMonthlyCost`, the guide's tiered Video SDK cost calculator, whose rates are examples that should be checked against current Zoom pricing.